A front-end lead at an online retailer wants her team to teach their coding agent how the codebase works but has no idea what to write first.

Andrew Qu, Chief of Software at Vercel, advises picking something you do a lot. When opening Claude Code to implement a feature or run an analysis, ask whether you have done something similar before. His example is a new page that needs authentication behind it and a header from somewhere else, a loose template already pieced together in a few places. That becomes a skill, packaged instructions recording what to lay out, what to reuse, what to reference and how data fetching works. His lower-lift option is to go to something like skills.sh, the registry he built, and find skills relevant to the stack, including Anthropic's official front-end design skill.